The full payments block from Anthropic ("Payments, account numbers, and financial records") creates a standstill for a Claude agent whose only payment tool waits for a person's approval. The block instructs Claude not to call that tool, but the person sees the request only if Claude calls it. There are two ways out. One is to add a separate tool that requests or queues the payment. The other is to remove the `Never initiate` and `Prepare the payment request` sentences from the system prompt and have a person approve each payment call.